**I heard planning for the next MCP release starts before the current one ships. So who's on the hook for what during that stretch? It sounds confusing.**

Release cycles in the Model Context Protocol (MCP) project overlap by two months, and ownership during that time is spelled out. The outgoing primary release manager stays accountable for the current release right up until it is published. Meanwhile the secondary release manager holds two roles at once: secondary for the current release and primary for the following cycle, whose planning they lead together with the newly selected secondary.

On release day, the release managers complete the handoff notes, recording the outstanding issues and who owns each one.